**Q: Ruby dev, new to Claude structured outputs. Do the SDKs do anything with schemas? Anything Ruby-specific?**

Yes to both. Structured outputs is the Claude API feature that makes a response follow a JSON schema you supply. Its SDK helpers involve two things: the way the SDKs transform schemas, and language-specific options, which exist for Java, PHP, and Ruby. Your language is one of those three.

The Rust SDK gives a concrete case of transformation: passing a schema through `anthropic::json_schema::transform()` before sending it moves constraints that the API doesn't support into field descriptions.

In Ruby, you can also send a plain schema yourself by passing `output_config` to `client.messages.create`, with a `format` holding `type: "json_schema"` and your `schema`. That route suits schemas from files, OpenAPI specs, or code that builds them at runtime.